MagicSchool's Chris Rohlfs, Staff Data Scientist for AI Trust, Safety, and Quality, praised Anthropic's leadership in API design in a Q&A with Anthropic. His reason was continuity across model upgrades: "When Anthropic upgrades its models, we don't have to rearchitect how we talk to them. Everything just works the same way." Rohlfs tied the point to the K-12 platform's scale, saying such stability matters a lot for a company running millions of classroom interactions a week.